How far back you read a Claude Enterprise MCP tunnel's logs depends on the goal. Tracing a failure covers the last 15 minutes of the client and the proxy. Confirming a test tool call covers only the proxy's last 2 minutes, so run that command within 2 minutes of the call. Checking the connection applies no time filter. The option behind these windows is `--since`, written with a space in the Docker Compose commands and with `=` in the `kubectl logs` commands (`--since=2m`, `--since=15m`). These checks apply to research preview tunnels from release 3.0.0.

```bash
docker compose logs --since 15m tunnel-client
docker compose logs --since 15m mcp-proxy
```